The Model Safety Disclosure Program that Anthropic runs on HackerOne is a disclosure program and is not a bug bounty. It exists to receive reports of model safety issues in Claude, including jailbreaks, prompt injections, and harmful outputs, and it offers no monetary rewards for them. A submission informs Anthropic of the issue without earning the reporter a payout.